The concept-map template of the Playground plugin's playground skill tells Claude to render the map with a `<canvas>` element and manual draw calls. It names patterns for mouse handling. Hit testing, which determines whether the pointer is over a node, checks the mouse position against node bounding circles on mousedown/mousemove. Dragging begins with a mousedown on a node, where the offset is tracked, and the node's position is updated on mousemove.